Midway through a quote round, the owner of a job shop, who does her own buying, hits a session where her working page cannot be saved. She needs to know whether the history is safe.

The Claude for Manufacturing supplier-quote-request skill tells Claude to print the sourcing tracking table in every run's output, saved or not. When the Open work page cannot be written, Claude is to say so in one line: "Not saved: your Open work page couldn't be written ([reason]). Paste this table back next time and I'll pick up from it." It must never say the event is being tracked.

If she returns with no stored `## Sourcing events` block and no pasted table, the skill has Claude ask which suppliers were sent what and when. It never reconstructs a send history.